**A site supervisor away from his laptop**

Tomasz photographs a handwritten delivery note on a building site, emails it to himself, and waits until evening to show it to Claude from a computer. The Claude mobile apps let him attach it on the spot.

In Claude for Android, he taps "+" and picks one of three options: "Camera," "Photos," or "Files." For a note he hasn't photographed yet, "Camera" fits. For a picture he already took, he picks "Photos," and for a supplier's PDF he picks "Files."

His colleague uses an iPhone. Claude for iOS follows the same pattern: tap "+" and choose "Camera," "Photos," or "Files." One label can differ there, since some versions of the iOS app show "Add files" in place of "Files."